**Q: If I remember correctly, thinking step by step is taught in the middle tier of Anthropic's Bedrock prompting tutorial, under the name "Precognition". Do I have that right?**

You do. In the Bedrock Edition of Anthropic's Prompt Engineering Interactive Tutorial, from the anthropics/courses GitHub repository, it is Chapter 6, Precognition (Thinking Step by Step), and it belongs to the Intermediate level. That level has four chapters in total. Chapter 4 is Separating Data from Instructions, Chapter 5 is Formatting Output & Speaking for Claude, Chapter 6 is Precognition (Thinking Step by Step), and Chapter 7 is Using Examples. All four pair a lesson with a set of exercises.